A tinkerer built his own upload routine for a Cardputer-Adv. The new files are on the device, yet the old program keeps running after his reset step. The m5-onboard skill in Anthropic's cwc-makers plugin explains why. The hard-reset pulse (DTR=False, RTS=True, 100ms, RTS=False) works only on devices with a UART bridge. On native-USB ESP32-S3 boards the DTR and RTS lines are not wired to EN or GPIO0, so the pulse is a silent no-op: files sit on disk while the old code continues. On those boards, a post-install reboot should use `mpy_repl.repl_reset()`, which sends this call through the MicroPython REPL:

```
machine.reset()
```

The skill's `install_apps.py` already reboots this way, so the problem appears only in custom flows that bypass it. The skill notes that this regression "bit us once".